**Smallest valid way to give a Claude Managed Agents agent the prebuilt tools? Do I have to list each one?**

No list is needed. Add an `agent_toolset_20260401` entry to the agent's `tools` array. Only `type` is required:

```json
{ "tools": [{ "type": "agent_toolset_20260401" }] }
```

The entry also takes two optional fields. `default_config` holds settings applied to every tool in the toolset, and `configs` is an array of overrides for individual tools.

Be aware that the bare form above enables all eight built-in tools, including `web_fetch` and `web_search`. The recommended setup uses both optional fields: put the `auto` permission policy in `default_config`, and disable the two web tools in `configs` until a job needs them.